**`sshHostAllowlist` in each configuration format**

`sshHostAllowlist` lists the hosts on which Claude Desktop on third-party (3P), 1.40609.0 or later, can run SSH remote sessions. In Claude Desktop's Linux configuration file, `/etc/claude-desktop/managed-settings.json`, it is a JSON array placed alongside the other settings. This example enables the feature for one domain:

```json
{
  "sshHostAllowlist": ["*.dev.example.com"]
}
```

The form changes with the delivery method. A `.mobileconfig` or registry policy takes the array written as a JSON string, and a bootstrap response holds the key inside the `codeSurface` object.